Software vendors frequently reserve API access for their higher subscription tiers, so a connector built against an API the owner can't use wastes an afternoon and may surface only as a 403 error from the token endpoint during testing. A short question beforehand prevents this, as in this example wording:

```
One thing before I build: ServiceTrade puts API access on Pro and above.
Which plan are you on?
```

Checking the plan tier first is an instruction to Claude in build-connector, a skill of Anthropic's Small Business plugin.